**Is the database migration in self-hosted Claude Managed Agents a one-shot thing? My upgrade failed and a colleague insists we can't run it twice.**

Your colleague is mistaken: the migration, which is the schema change that runs before the servers start, is safe to repeat.

Recovery from a failed upgrade has three steps. Read the migration and server logs, fix whatever caused the failure, and start the new release again.

On Kubernetes, be careful if `helm upgrade` hung or timed out. The migration's Job keeps running after a Helm timeout, and another attempt restarts any unfinished index build, so check on the migration before you retry.